Who looks at Safety Cases once a company keeps Enterprise Frontier Safeguards data in its own bucket? Its own people must. On Claude Platform on AWS, the beta's customer-owned storage option can't be used with Anthropic's review left on, so the work moves to reviewers at the customer. The setting that needs to be turned off is named Anthropic Human Review.